**Letting Claude replace text in a stored document**

To change wording in a document held by a Model Context Protocol (MCP) server, Claude has to supply a document ID, the existing text and the replacement. Python's `replace` does the edit, and the result is written back to the `docs` dictionary. Claude is told in the argument description that the existing text must match exactly, whitespace included. On a `FastMCP` server called `mcp` (MCP Python SDK, version 1), with `Field` from Pydantic, this is the `edit_document` tool, which raises `ValueError` for an unknown ID:

```python
@mcp.tool(
    name="edit_document",
    description="Edit a document by replacing a string in the documents content with a new string."
)
def edit_document(
    doc_id: str = Field(description="Id of the document that will be edited"),
    old_str: str = Field(description="The text to replace. Must match exactly, including whitespace."),
    new_str: str = Field(description="The new text to insert in place of the old text.")
):
    if doc_id not in docs:
        raise ValueError(f"Doc with id {doc_id} not found")

    docs[doc_id] = docs[doc_id].replace(old_str, new_str)
```